**Why enabling retention may be the wrong first move**

Switching on data retention changes what is kept, and it addresses just one of two reasons that a Claude API call to Claude Mythos 5.2, 5.1 or 5 can be refused. One reason is a configuration that doesn't satisfy the model's 30-day retention requirement. The other is that the organization lacks access to that model. Have the account team confirm access before touching the retention setting, because either cause can surface as a 404 `not_found_error`.